**Bad news now, good news after confirmation**

Deterioration reaches the on-call channel immediately, while recovery is announced only after a further cycle agrees. That asymmetry appears in the invented checkout log `weather-week.md` in Anthropic's anthropics/oncall-kit repository, where a weather routine labels system health with a mood. A move from `sunny` to `overcast` was posted in the cycle that detected it. The later move to `partly_cloudy` was computed at 15:30 on Tuesday, skipped, and posted at 15:50 once confirmed. The log marks the waiting cycle as HELD and credits the immediate post to gate 6.